MCP Events, the Beta event-subscription extension of the Model Context Protocol, defines three delivery modes: poll, push and webhook. It has three because deployments differ. A serverless server can't hold a connection per subscriber, a client behind NAT can't receive a callback, and a cost-sensitive client shouldn't poll. No single mode is mandatory. For each event type the server lists any non-empty subset of the modes, and the client SDK picks one that it can use.